Claude for Google Workspace is an add-on from Anthropic that lets Claude work inside Google Docs, Sheets, and Slides. Anthropic announced on October 6, 2026 that the add-on was in public beta on all paid plans. The announcement appeared in the Claude changelog with a Beta label, under the headline "Claude now works inside Google Docs, Sheets, and Slides".